**Question:** To keep things "honest," our Claude API eval never retries. If a call comes back 429 or 529, that's reality, right?

**Answer:** It tells you about the serving conditions at that moment and nothing about the prompt or model under test. Those are transient errors, and when a harness leaves them unretried they show up as spurious failures. They can also skew a comparison: one variant can look worse because it happened to collect more of them, or one time of day can appear to score lower. Retry them using jittered backoff with a cap on attempts, and record how many attempts each row took. A call still failing after its retries goes to `errors.jsonl` rather than into the scores.